An IT manager has watched staff abandon new software because it meant leaving the apps where their work happens. She needs a way to judge whether an AI tool will end up as one more ignored tab.

Blank Metal, an AI-native engineering firm, applies a recurring test. Chief Revenue Officer Elli Rader put it to Anthropic this way: "can this model operate inside the workflows people already live in, or does it create another context switch?"

Rader said Claude Cowork works as an operating layer because it is a workspace and not just a chat window, and she gave three reasons. Connectors to Salesforce, Slack and M365 meant that Claude could operate inside actual business workflows. Skills meant that solutions could be packaged and shared org-wide. The Excel and PowerPoint add-ins met people inside the tools they were already using. She saw this on her own team and across client teams.